During a code review, Daniel sees that a teammate has proposed forty new lines for the instructions their coding assistant loads, most of them covering situations nobody has ever run into. He wants a fair test for deciding which lines stay.

Anthropic's November 2025 guide to CLAUDE.md, the project context file used by Claude Code, supplies one: "Each addition should solve a real problem you have encountered, not theoretical concerns about what Claude might need."

The guide also describes what the file is for. It provides architectural context, establishes workflows, and connects Claude to development tools. Daniel can ask of each proposed line whether it responds to something that actually went wrong or had to be repeated. A note added because the team kept re-explaining its deployment script passes. A paragraph about a hypothetical migration that no one has planned does not.